A budget widget for a language-learning app shows $0 whenever its query returns no rows. One morning it shows $0 for a service that is clearly busy.

With Claude Platform's Usage and Cost Analytics API (beta; `/v1/organizations/analytics/usage` and `/v1/organizations/analytics/cost`), an empty result isn't always zero spend. The widget should rule out these causes:

- No data has landed yet for any part of the range. In that case `data` is empty and `data_refreshed_at` is `null`.
- A filter holds an unknown ID or a misspelled `models[]` value. It matches nothing, and no error is returned.
- The organization is on Claude Enterprise and filters on `api_key_id`, `workspace_id` or `service_tier`, which likewise matches nothing without an error.

When `data_refreshed_at` is `null`, the widget can display "pending". Otherwise, rerunning the query without filters helps reveal a bad filter value.